# Lecture notes: how far a `system.message` reaches

Two questions come up when a developer first meets the `system.message` event in Claude Managed Agents (beta, header `managed-agents-2026-04-01`): how long the message lasts, and which part of the session receives it.

**Reach in time.** A session is a running exchange of events between an application and an agent. On a model that supports the event, `system.message` hands the agent privileged system-level context while that exchange is under way. The context governs the turn it arrives with and every turn that follows.

**Relation to the system prompt.** The agent definition already has a top-level system prompt, set by its `system` field (`System` in C# and Go, `system_` in Ruby). A `system.message` leaves that prompt in place. The server appends the event's content to the session's system context as a turn with `role: "system"`, so after the event the session has both the original prompt and the appended turn.

**Reach across threads.** The event lands on the primary thread only. An agent may have subagents with models of their own, but because the message goes only to the primary thread, the API doesn't check those models.

**What the API checks.** Support for mid-conversation system injection differs by model. The Managed Agents row under "Availability of mid-conversation system messages" in the documentation shows which models have it. The agent's primary model is the one that counts: if it lacks support, the API rejects the event with the validation error `model_does_not_support_mid_conversation_system`. A subagent model with support doesn't prevent that rejection, and a subagent model without support doesn't cause it.